**Does the code execution setting have anything to do with sensitivity labels?**

*Someone on my team claims it does, which sounds unrelated to me.*

Your teammate is correct. Word and PowerPoint files in a chat with code execution off are among the content that reaches Claude only as text, and they have no Microsoft Purview sensitivity labels in the Compliance API. That holds for file metadata, chat messages, and the Activity Feed alike.

Two other cases behave the same way: Word and PowerPoint files in a project on claude.ai, and text from Claude connectors. These three are examples, so other text-only content may lack labels too. Purview labels in the Compliance API are in beta for Claude Enterprise organizations.